**Message threads, pricing and prompt caching**

A message thread (beta) on the Claude Messages API keeps a conversation on the server so that later requests send only new messages. It does not change pricing, and it does not change rate limits. It also caches nothing on the developer's behalf. Prompt cache breakpoints are still chosen by the developer, as they are without a thread, although some caching limits differ when a thread is in use.